A clinical operations lead is listing rival studies. Some have journal papers, one has results only in a registry, and another is known only from a company announcement. He needs a consistent way to reference them.

The asset-comps writing style guide in Anthropic's anthropics/life-sciences repository calls for the NCT number, the ClinicalTrials.gov trial ID, as a clickable link, plus the trial name or acronym if available:

```markdown
Phase 3 [[TRIAL] trial (<NCT ID>)](https://clinicaltrials.gov/study/<NCT ID>)
```

For results, the link depends on where they appear. It goes to the publication if the results are published, to ClinicalTrials.gov if they are posted there, and to a company press release if nothing else reports them.